The subject of a GitHub Actions token comes in more than one format, so limiting Claude API access to pushes on main is done with claims instead. In the Anthropic Terraform provider, `match = { claims = { ... } }` holds `repository_id`, `repository_owner_id`, `ref = "refs/heads/main"` and `event_name = "push"`. The granted access is `oauth_scope = "workspace:developer"`, and the identity is `target = { service_account = { service_account_id = ... } }`. Those arguments, along with `name`, `issuer_id` and `workspace_id`, make up an `anthropic_federation_rule` resource.